"Try speaking out loud," lesson 18 of the Claude Academy course AI Fluency for Scientists (beta), supplies an opening for a message dictated to Claude through the microphone button. The learner starts by saying: "I want to talk through a problem I've been having. Play back what you're hearing, and give me a suggestion for the best way to move forward." The learner then keeps talking about the problem for two minutes.